Sending a message to a session is one step of a larger job, and in the trace that step should own the Anthropic TypeScript SDK span. Three moves achieve it with OpenTelemetry: obtain a tracer, await the SDK call inside an async callback that runs with your span active, and close the span in `finally`. The matching calls are `trace.getTracer`, `tracer.startActiveSpan` and `span.end()`. Here the wrapped call is `client.beta.sessions.events.send`, in the SDK's beta namespace.

```typescript
const tracer = trace.getTracer("my-service"); // trace from @opentelemetry/api

await tracer.startActiveSpan("summarize_issues", async (span) => {
  try {
    await client.beta.sessions.events.send(session.id, {
      events: [{ type: "user.message", content: [{ type: "text", text: "List the open issues" }] }],
    });
  } finally {
    span.end();
  }
});
```